**Which API supplies rosters, roles, and groups?**

Three jobs draw on the same Claude Enterprise data: starting an eDiscovery user list, populating a reporting dashboard, and comparing group members with an outside system of record. All of them need to know which linked organizations exist, who is in each one, which roles each defines, and who belongs to each group, whether the group is role-based access control (RBAC) or provisioned by SCIM (System for Cross-domain Identity Management). That information comes from the directory endpoints of the Claude Compliance API.